The policy-monitor skill of the privacy-legal plugin (in Anthropic's claude-for-legal GitHub repository) has a catch-all entry for VPPA, CPNI, DPPA and other sectoral regimes, alongside its dedicated entries for GLBA, HIPAA, FERPA and COPPA. When one of these appears in the regulatory footprint, the sweep diffs practice against that regime's specific notice or consent regime. It flags processing activities that the regime restricts and that the configured notice does not reflect.